**How do I say "cloud" in a Managed Agents environment config? (Go)**

*I expected something like a string set to "cloud" in the params. What does the Go SDK want, and where do network rules go?*

In the Go SDK you choose cloud by filling in a union field. Set `Config` on `anthropic.BetaEnvironmentNewParams` to an `anthropic.BetaEnvironmentNewParamsConfigUnion` and give its `OfCloud` field a pointer to `anthropic.BetaCloudConfigParams`. Network settings sit inside that cloud struct, in its `Networking` field, which is another union.

```go
Config: anthropic.BetaEnvironmentNewParamsConfigUnion{
    OfCloud: &anthropic.BetaCloudConfigParams{
        Networking: anthropic.BetaCloudConfigParamsNetworkingUnion{
            OfLimited: &anthropic.BetaLimitedNetworkParams{
                AllowMCPServers: anthropic.Bool(true),
            },
        },
    },
},
```

Pass the params to `client.Beta.Environments.New` to create the Claude Managed Agents environment. This sample picks limited networking and allows MCP servers.